Running a discovered tool is the developer's job, even though Anthropic's servers ran the search that found it. When a Claude 4.5 or later model uses Claude Platform's tool search tool to locate a deferred tool like `get_weather` and then calls it, the application executes the tool and returns a `tool_result`, exactly as with a tool loaded up front. The signal that this step is due is a response ending with `stop_reason: "tool_use"`.